**Starting a new agent: tool runner or custom loop?**

*Our team is sketching a small agent on the Claude Messages API with three ordinary tools. A colleague says we need our own code to check `stop_reason`, run the tools and format the results. Is there something built in?*

There is: the SDK's tool runner, which is the simpler choice for most use cases. Without it, you check each response for the `tool_use` stop reason (Claude is calling a tool), execute the tool, send the result back and repeat. The tool runner handles tool execution automatically with much less code, and it manages the `tool_use` loop, result formatting and retries for you.

One limit matters before you commit. The tool runner does not support async tools. If any of your tools are async, build a dedicated async tool loop instead.